**Retrieval and analysis: the argument behind Hebbia's platform**

A system that answers questions about documents can find passages that look relevant, or it can analyze the whole body of material. Retrieval-augmented generation (RAG) belongs to the first kind: it retrieves relevant text and passes it to a language model. The Claude customer case study on Hebbia, an AI platform for knowledge work, argues that such traditional retrieval methods fall short as the volume of data grows exponentially. In its account, they cannot handle the nuance, context and scale that meaningful insights require.

Divya Mehta, a Product Manager at Hebbia, put a number on the gap. By her figure, basic AI chat applications fail on 84% of real-world queries. "These questions required analyzing vast amounts of data across multiple documents. Simple retrieval of relevant text wasn't enough—users needed comprehensive analysis to generate meaningful insights," she explained.

Finance and law are the fields where the case study finds the problem sharpest. A critical decision there can depend on thousands of dense documents and on several linked steps of reasoning. Hebbia built its platform for this kind of work and uses Claude to power it, analyzing large quantities of complex documents and turning them into insights that a knowledge worker can act on.

Comprehensive analysis means working through far more material than retrieval does, and Hebbia's platform handles massive document sets in parallel. Mehta described the effect on a large job this way: "running 700 rows is actually not that different than running 10."